While patching Anthropic's Ruby SDK, a platform engineer named Ingrid stores a list that the caller passed in. Later the caller appends to that same list, and the SDK's stored setting changes with it. She wants to know what the project expects here.

The anthropic-sdk-ruby `CLAUDE.md` states that immutable things should actually be immutable, and it spells out four habits:

- Freeze constants and lookup tables.
- Deep-freeze whatever is handed to user code, using `Util.deep_frozen_copy`. The middleware path already does this for `APIRequest`, the request object that middleware receives.
- `dup` caller-supplied arrays and hashes before storing them.
- Don't hand out references that let callers mutate state presented as fixed.

Ingrid's bug falls under the third habit, so she calls `dup` on the array before storing it and the caller's later edits no longer reach it.